**What do the bracketed tags in a `/legal-clinic:draft` document mean?**

They are inline flags, and the `/legal-clinic:draft` skill from Anthropic's claude-for-legal repository uses three kinds. `[FACT NEEDED: ...]` appears where the document requires a fact that the case notes don't contain, for example:

```
[FACT NEEDED: client's entry date — get from I-94 or ask client]
```

`[VERIFY: ...]` marks a legal or factual assertion that has to be checked before the document is filed. `[UNCERTAIN: ...]` shows up where the skill is genuinely unsure and says so instead of guessing. The first points to missing information, the second to a claim awaiting confirmation, and the third to the skill's own doubt.